A plant-care chatbot uses just one agent, so its developer is puzzled to find thread events in the log and suspects that extra agents were started by mistake.

Nothing is misconfigured. In Claude Managed Agents (in beta, header `managed-agents-2026-04-01`), every session emits `session.thread_status_running` for its primary thread when that thread begins executing. Two related events describe other states. `session.thread_status_idle` means a thread finished its turn and awaits input, and it includes a `stop_reason`. `session.thread_status_rescheduled` means a thread hit a transient error and is retrying automatically.

The picture changes if the chatbot later adds a pest-identification agent and becomes a multiagent session. Child-thread transitions are then cross-posted to the primary stream as well, so a thread status event on that stream may describe a child thread instead of the primary one.